**Q: I'm browsing Anthropic's claude-tag-plugins repo on GitHub. Does the Datadog plugin include some kind of list of API endpoints, and how much of Datadog does it cover?**

Yes. The claude-tag-plugins repository holds plugins that connect the @claude agent to common SaaS services, one plugin per service. Its `datadog` plugin contains a skill named `datadog-api`, and that skill's file `references/api.md` is titled "Datadog REST API — Endpoint Reference". The full path is `datadog/skills/datadog-api/references/api.md`.

The file covers fourteen areas: validation and org, metrics, logs, monitors, downtime, dashboards, SLOs, events, APM/traces, incidents, notebooks, hosts and tags, users and teams, and RUM. It also points to Datadog's official docs at `https://docs.datadoghq.com/api/latest/`.